Nadia, a training coordinator, wants Claude to check new course handouts against her twelve-point quality checklist. Her plan is to paraphrase the twelve points in Slack and ask Claude to remember them for the channel.

For Claude Tag document reviews, the checklist belongs in a document that Claude can read, not retold in channel memory. There are two suitable places for it: inside the channel's connected tool, such as Google Drive, Notion, or Confluence, or linked in the Slack channel.

Nadia leaves the checklist in Notion, where it already lives, and refers to it by name when she asks for a review:

```text
@Claude review the onboarding handout against the quality checklist, and post one finding per item.
```

Claude reads the checklist document itself and posts its findings in the thread.